# Header values that Claude Code refuses to send

Some of the values that Claude Code reads from environment variables and settings end up in HTTP request headers, and headers cannot carry every character. A line break, a NUL byte, or any character above `U+00FF` is not allowed. A curly quote and a zero-width space both fall into that last group. When Claude Code finds such a character in a value it is about to send as a header, it raises the invalid request header value error. The request is stopped before anything is sent, and the message names the variable or setting to fix.

Most cases begin with a paste. A credential copied from a document or a chat can bring along an invisible character or a stray line break.

Bearer tokens give a typical example. If the token in `ANTHROPIC_AUTH_TOKEN` or `CLAUDE_CODE_OAUTH_TOKEN` holds a forbidden character, the message opens with `Invalid auth token · Fix external auth token`. A full message looks like this:

```text
Invalid auth token · Fix external auth token · Invalid Authorization header value from ANTHROPIC_AUTH_TOKEN: it contains a line break at character 41 (120 characters on 2 lines).
```

Everything after the second `·` describes the problem. Character positions start at one. Because Claude Code assembles the description from fixed phrases and character counts, the token itself never appears in it.

The check does not cover every setup. Claude Code runs it for requests that go to the Claude API directly and for requests that pass through an LLM gateway. On a third-party cloud provider such as Amazon Bedrock, Claude Code does not run the check before sending.